A developer who builds on Claude's OAuth sign-in should expect that an endpoint, a request parameter or a behavior may change, and that the feature may not suit a production deployment. These cautions come from its status: signing in with Claude is prerelease software that Anthropic classes as a Beta Service. Two sets of terms govern it. One is the developer's own agreement with Anthropic (the Commercial Terms of Service is one example), and the other is the Service Specific Terms.